# Troubleshooting: `does not support async tools` names an unexpected model

**Applies to:** Claude Managed Agents (beta, header `managed-agents-2026-04-01`), when creating a session with the `async_tools` field.

**Symptom.** Session creation returns status 400 with error code `async_tools_unsupported`. The message includes `does not support async tools` and names a model, which may not be the one that you expected the session to run on.

**Meaning.** The named model has no support for async tools. The surprise usually comes from how widely the API looks. It examines these models:

1. The agent's own model, as it stands after any configuration overrides have been applied.
2. The model of every predefined agent that the agent lists. A listed agent counts even if the session would never start it.

The advisor's model is outside the check, so it can't be the reason for this error.

**How to find the culprit.** Read the model name in the message. Compare it first with any override in your creation request, because the overridden value is the one being tested. If it doesn't match, go through the predefined agents that your agent lists, including those you regard as unused.

**Fix.** Choose a model that supports async tools in the place where the named one appears. If the session doesn't need async tools, omit `async_tools` instead.

**A similar error.** The code `async_tools_unsupported` also comes with the message text `is not available for this session`. That text means Anthropic doesn't offer async tools to the caller or for this session's configuration, or no longer offers them. The remedies there are to omit `async_tools` or to contact support.